**Options the `browser_toolset_20260801` entry rejects**

The `browser_toolset_20260801` entry in the `tools` array declares the Claude API's browser use tool, an Anthropic-defined client toolset whose calls your application runs. It does not accept `name`, `strict: true`, `input_examples`, `defer_loading` placed on the entry itself, or a code execution caller in `allowed_callers`. Client toolsets support none of these, and sending one causes an `invalid_request_error`. An entry that avoids them looks like this:

```json
{ "type": "browser_toolset_20260801" }
```